**Where did `signature` go on this thinking block?**

*I log every thinking block's signature from the Claude API for debugging. Since we switched on Resumable Messages, a few log rows are blank, always on turns that paused. Is the API dropping data?*

No data is lost. With Resumable Messages enabled (a beta feature, header `resumption-2026-10-08`, that lets a turn pause and continue later with a token), a turn can pause while a `thinking` block is still incomplete. An incomplete `thinking` block has no signature yet, and the signature arrives when the block completes. Your blank rows match thinking that was cut off mid-block. Let the logger accept a missing signature on incomplete thinking, and record the signature once the resumed turn finishes that block.